**Choosing how to divide eval cases**

Two questions settle how to carve up an eval before iterating on a Claude app: how many cases exist, and whether the metric compares cases with one another. Few cases, or a ranking or pairwise-ordering metric, point to leaving the set whole. Around 150 cases or more open the option of a third slice called validation, though the added record-keeping rarely pays off. Everything else falls to the default, a two-way train/test split.